**I've managed engineering teams for years, and my hunch is that once everybody is using agentic coding, the tooling stops being the real problem and the way the org works becomes the problem. Is that roughly the pitch of Fiona Fung's Code with Claude session?**

Yes, that is the argument in the description of her session on running an AI-native engineering organization. It says: "When agentic coding goes from individual tool to org-wide default, the tool isn't the hard part...your processes are." The claim carries a condition. It applies to the shift from individual use to an organization-wide default, and at that stage it places the difficulty in the organization's processes. Fung, Director of Engineering for Claude Code, uses the session to go through what broke at Anthropic, namely review, ownership and hiring.